**Removing local storage does not strip all secrets from an export**

Taking the local storage folder out of a Claude Office add-in export still leaves connector tokens and conversation text behind. The sign-in credentials are in local storage, and on Windows that `Local Storage` folder covers the entire profile, so credentials of other add-ins and sites may be there as well. A user signs in again on a rebuilt machine either way. Anthropic's `claude-for-msft-365-install` plugin places the connector tokens in a separate database, found within the `.indexeddb.leveldb` folder on Windows and as a standalone folder on macOS, called `claude-mcp-gateways`.